**Q: Have a meeting ID and an OAuth token. What request fetches the Zoom meeting?**

Send a GET request to `https://api.zoom.us/v2/meetings/{meetingId}` with a valid OAuth access token in an `Authorization: Bearer` header. That is how the partner-built Zoom plugin in the `anthropics/knowledge-work-plugins` repository does it in its "Meeting Details with Event Subscription" guide. The guide's sample function, `getMeetingDetails(meetingId, accessToken)`, makes the call with axios:

```javascript
const axios = require('axios');

const response = await axios.get(
  `https://api.zoom.us/v2/meetings/${meetingId}`,
  {
    headers: {
      'Authorization': `Bearer ${accessToken}`
    }
  }
);
```

The function then reads the meeting from `response.data`.